**Entra tokens on Azure last 24 hours, so my AKS workload's token for the Claude API exchange does too, correct?**

That figure belongs to managed identity tokens, such as those on VMs or App Service, which carry up to 24 hours between `iat` and `exp`. With Entra Workload Identity on Azure Kubernetes Service (AKS), the token comes from a `client_credentials` exchange, and its default lifetime is a random value between 60 and 90 minutes.

This affects `max_jwt_lifetime_seconds`, the longest token lifetime your Anthropic federation issuer accepts. The Claude Console wizard's `7500` covers the AKS default. A tenant token-lifetime policy or Continuous Access Evaluation can extend the lifetime, so subtract `iat` from `exp` on a decoded token and raise the setting if needed. A tenant that also runs managed identity workloads should use `86400`, which covers both paths.